`$.prompt.media` and `$.session.identity()` are two Claude Code APIs added in version 2.1.299 (October 14, 2026) for mods installed by managed settings. With `$.prompt.media`, such a mod's `prompt.submit` hook can read the bytes of an image or document attached to the prompt. Calling `$.session.identity()` reports how the session is signed in, and it also returns the session's organization and email when the managed `forceLoginOrgUUID` setting lists that organization.